Hugging Face Skills, a plugin in the Claude plugin marketplace, has an authentication requirement. Using it requires a Hugging Face account with an `HF_TOKEN`, the token by which the user authenticates. The listing states this condition for the plugin, which offers model training, dataset management, evaluations, and other Hugging Face Hub operations from within Claude Code.